MCP servers behind a Claude Enterprise MCP tunnel have three requirements to meet. Each server must use the Streamable HTTP transport. Each must require OAuth. Each must also fit the limits for MCP servers. These are prerequisites of the tunnel setup with Docker Compose, in which the servers are added to claude.ai as connectors.